**Tracing a disconnected Microsoft Entra tenant in Claude Enterprise**

To confirm that a Microsoft Entra tenant was disconnected from a Claude organization, and to learn which tenant it was, an Owner or Primary Owner can check the audit logs, available on Enterprise only. The tenant is identified by its ID, recorded in the event info as `entra_tenant_id`. The disconnection itself is logged under the event name `org_entra_tenant_unlinked`. An export of the logs reaches back 180 days.